**How to close out the Claude Enterprise seat migration**

Anthropic converts Standard and Premium seats in a Claude Enterprise organization to the single Claude Enterprise seat. Seats convert in place, so no invites are re-sent. Once the conversion is complete, an admin works through these steps.

1. **Ask everyone to log out and log back in.** This applies to all employees: the Primary Owner, Owners and Users. A fresh login refreshes the experience and ensures that legacy settings are not cached.

2. **Tell users that their work is intact.** The migration preserves all data, including conversations, projects, memories and uploaded files. Nobody loses chat history or a project.

3. **Check billing.** Open Organization settings → Billing and confirm that the number of Claude Enterprise seats matches expectations. Billing line items now carry the seat name "Claude Enterprise" in place of Standard or Premium.

4. **Spot-check assignments and caps.** Organization settings → Members shows whether users hold the Claude Enterprise seat, and Organization settings → Usage shows whether the org-level and individual spend caps carried over.

5. **Review SCIM, if the organization uses it.** SCIM provisions Claude accounts from the company's identity provider (IdP), which becomes the source of truth for user accounts once SCIM is enabled. With group mappings enabled, confirm that group assignments reference the new seat type. If a group has been renamed in the IdP, for example to drop the word "Premium" from its name, it must be re-synced. The path is Organization settings → Organization and access → User provisioning → SCIM directory sync → Sync. Members of a group whose name no longer matches lose access until the mappings are updated.